Marek looks after a small fleet of Linux VMs that run Claude Code sessions on his company's own hardware. Out of habit, he wrote a script that restarts the process on the same machine whenever it stops, and a health probe that recycles machines that don't answer.

A Claude Code self-hosted runner, the process that takes sessions in a self-hosted environment, should be started only once, on a fresh VM. When the runner exits, Marek should replace the whole VM instead of restarting it.

His probe needs two adjustments, because his runners sit behind the self-hosted Agent Proxy (public beta) and under the runner egress rule, which limits their network traffic. If a `/healthz` check triggers the replacement, he adds the check's source to the rule's `<monitoring-range>`. He also delays the first check until the runner can register.